A list of claude.ai project IDs prepared for tagging can include classic projects whose activity has moved elsewhere. When a classic project is upgraded, new work shifts to a different project with a different ID in the new projects experience, and the original gets archived. The archived state is therefore a hint: before sending such an ID to the beta project tag endpoints, consider whether an upgraded project is the real target.